A training coordinator hopes to learn which prompts staff write most often and asks the security team to pull chats and uploaded documents from the audit feed they already collect. The Claude for Government Compliance API cannot supply that. It returns governance and audit events only, and it does not return conversation content, files, or anything users type into Claude.

What the coordinator could get from `/gateway-api/v1/compliance/activities` is administrative activity: for example `user.signed_in` events showing who signed in and when, or `user.created` events showing new accounts. Each event has a type, a timestamp, an actor and fields specific to that type. To gather sample prompts, the coordinator needs a route other than this API.